The Claude apps are a better fit than Claude in Chrome, the browser extension, for two kinds of research. One is exploratory research, where the user doesn't know exactly where to look and needs Claude to discover relevant sources. The other is complex synthesis across many sources, such as a report that pulls from dozens of articles or academic research that requires extensive citations.